`client.skills.list()` is the Claude Python SDK call for discovering which Agent Skills a workspace can use. Its results include both kinds: Skills pre-built by Anthropic and custom Skills that were uploaded to the workspace. The `source` parameter filters by type, and `source="custom"` keeps only the custom ones.

```python
client = anthropic.Anthropic()

for skill in client.skills.list():
    print(f"{skill.id}: {skill.display_name} (source: {skill.source.type})")

custom_skills = client.skills.list(source="custom")
```